**I added the cache marker to my one tiny tool, but Claude doesn't seem to cache it. Did I break something?**

Probably not, since the likely cause is length. In Claude's prompt caching, the `cache_control` field sets a cache breakpoint, and a breakpoint whose content up to that point is under the minimum length doesn't write anything to the cache.

What counts is the content up to the breakpoint, and the caching order is tool schemas, then system prompt, then message history. A breakpoint on the last tool therefore needs the tools alone to reach the minimum. If they don't and you later change the system prompt, you won't get a partial read of the tools from the cache. Check `cache_creation_input_tokens` in the response's usage field to see how many tokens were written.